**When the cache lapses despite the refreshes**

An expired entry has to be written again, and in one of Anthropic's Claude Sonnet 5.5 triage sessions that happened before two turns. Cache writes reached 214,000 tokens, well beyond the 80,000 to 85,000 of the two sibling runs, and the bill was 38% higher than that run's 1-hour session. The session paused 6 minutes before every turn on the 5-minute prompt cache, and Anthropic left it out of the reported 6-minute results. The cause was a timeout in 2 of its 39 keep-alive requests, the calls meant to refresh the cache.